The middleware behind a museum audio-guide chatbot performs two tidy-ups before calling the Claude API. It lifts a mid-tour `role: "system"` notice ("the east wing has closed") into the top-level `system` field, and it deletes `tools` once no more exhibit lookups are wanted.

Both shortcuts break preserved thinking, the mechanism by which the API accepts a replayed `thinking` block only if the conversation before it is unchanged. Moving the system message into `system` invalidates every thinking block in the conversation, and removing `tools` changes the tool set that the check compares.

Leave the closure notice at the position where the caller put it and replay it verbatim. To switch off lookups, keep `tools` intact and send:

```json
"tool_choice": {"type": "none"}
```

`tool_choice` is not part of the compared conversation today, so changing it is not an edit.